A developer at a freight company connects his dispatch app to several Model Context Protocol (MCP) servers, some of them old. He worries that asking for a trackable, collect-it-later job will make an older server fail the call.

MCP tasks, as designed in proposal SEP-1686 (created 2025-10-20), handle this case. The client sends a task-augmented request, meaning an ordinary request that also carries task metadata. When a server has no task support for that request type, it ignores the metadata and delivers the result as usual through the original request/response flow. His app therefore has to keep listening for the normal response.

This describes the accepted design behind the experimental tasks feature in the `2025-11-25` specification. The draft specification moves tasks out of the core protocol and into the `io.modelcontextprotocol/tasks` extension (SEP-2663), and the current specification is authoritative.